**Making a Claude Code mod's pane larger or smaller**

A user who needs more space for a pane that a Claude Code mod opened first gives it keyboard focus, then presses Ctrl+X and after it Left or Up. Shrinking it again takes Ctrl+X and then Right or Down. There is a ceiling for the sidebar layout, where the pane is beside the transcript: 45% of the terminal's width is as wide as it gets, and further resize keys don't widen it past that.